**A member renamed a plugin in claude.ai: what the Plugins API shows**

When a Claude Enterprise member renames their own plugin in claude.ai, the Plugins API reports the new value for that plugin. Organization-owned plugins do not behave this way, because their value stays fixed. An inventory script should also expect repeats: plugins in different marketplaces of one organization can carry the same value, as uniqueness applies per marketplace. The field with these rules is the plugin object's `name`.